**`claude plugin eval . --disallow-tools Agent TaskStop`**

This Claude Code shell command, run from a plugin's root directory, executes every case in the plugin's eval suite with two built-in tools removed, `Agent` and `TaskStop`:

```bash
claude plugin eval . --disallow-tools Agent TaskStop
```

The `.` is the target and comes first, because the option reads everything after it as a list of tool names. As confirmation, the output prints `Removed from Claude's tools in every case` followed by both names. Claude Code v2.1.299 or later is required.